**The step that is easy to forget when configuring compaction in Rust**

A compaction edit placed in `context_management` looks like a complete configuration, but the request still lacks its beta header. The Claude API Rust SDK does not infer headers from the beta fields that a request uses, so the developer names the header explicitly on the beta `MessageCreateParams`:

```rust
let params = params
    .context_management(BetaContextManagementConfig::new().add_edit(BetaCompact20260112Edit::new()))
    .add_beta("compact-2026-01-12");
```

These types come from `anthropic::types::beta::messages`. The header value for the compaction beta is `compact-2026-01-12`.